An intercompany reconciliation in Claude Cowork has several data needs, each served by its own connector. General ledger detail and intercompany subledgers come straight from the system of record through NetSuite. An Excel workbook with working formulas, tie-outs and a tab for uploading journal entries gets built through Microsoft 365. The FX (foreign exchange) rate sheet and the prior period's reconciliation can be read from the shared close folder through Google Drive, which is marked optional.